**Q: Anything to measure before handing a process to an AI agent?**

Yes. The practice is called "record baselines" in Anthropic's guide "The AI investment firm." Before an agent takes on a core process, the firm records two things about the people who do the work today: how long it takes them and how often they get it right. The guide gives two example measures. One is the number of days it takes to close the books. The other is the number of hours it takes to get from an earnings print to a position.